**Q: What does a code path need in order to make the inventory in the Claude Security plugin's Early Reachability Audit?**

A: Two conditions must hold together. The path has to be sensitive, complex, or both, and it has to be early against any of three boundaries: authentication, interaction or protocol state. Early means reachable before the peer is authenticated, without any action by the victim, or before the protocol transition that should gate the path. One boundary is enough. The Early Reachability Audit, which is stage 2 of the attack-surface-analysis skill in Anthropic's Claude Security plugin for Claude Code, also requires that both criteria be "recorded as evidence, not impressions": sensitivity is shown with code, and complexity is shown with numbers.